Three nested keys lead to the reason a message thread request failed (beta, the Claude Messages API's short-lived stored conversations): `error`, then `details`, then the code itself. Not every API error carries a code, so the lookup should give `None` instead of failing. With Anthropic's Python SDK, substitute an empty dictionary wherever a level is absent, starting from the caught `anthropic.APIStatusError` `e`:

```python
body = e.body if isinstance(e.body, dict) else {}
code = ((body.get("error") or {}).get("details") or {}).get("error_code")
```

The value found, for instance `thread_unsupported_request`, is the error's `error_code`.